**Making a prompt input mandatory in MCP**

By default, a user may skip an argument when invoking a Model Context Protocol (MCP) prompt, the kind of reusable template that servers supply. An argument defined with only a name and a description counts as optional. A server author who cannot do without a value, such as the departure city for a trip, has to say so in the definition:

```json
{
  "name": "origin",
  "description": "City to depart from",
  "required": true
}
```

The setting that makes the difference is `required` with the value `true`.